The Claude Code IDE extension isn't installed or updated when you start `claude` on Claude Code v2.1.318 or later. Earlier versions worked differently. Before v2.1.318, starting `claude` in a VS Code, Cursor, or Devin Desktop terminal installed or updated the extension, unless the `autoInstallIdeExtension` key in `~/.claude.json` was `false`. On the newer versions, the key governs whether the `/ide` command installs the extension when you run it from an external terminal.